A travel agency's tech lead is planning an itinerary agent that calls the agency's own fare lookup from a sandbox on company machines. Her team works on AWS, and before committing she wants to know how mature this capability is and where it is offered.

What she describes is custom tools in self-hosted sandboxes: tools run by her own code, which a worker inside her sandbox can serve. The capability belongs to Claude Managed Agents, whose status is beta, with the beta header `managed-agents-2026-04-01`. It is available in beta on the Claude API and in beta on Claude Platform on AWS, so her plan can name either one. Supported models include `claude-opus-5-6`, `claude-sonnet-5-6` and `claude-haiku-5-5`. For the fare lookup itself, she declares a `custom` entry in the agent's `tools` and registers the implementation with the SDK worker.